Jackie Vullinghs, Partner at the venture capital firm Airtree, described the result of using Claude Cowork for staff self-reviews this way: "we spend more time on reflection and better feedback conversations, not on the writing itself." Cowork draws on the goals, metrics and one-on-ones that Airtree tracks in Notion, guided by a prompt from the firm's Head of People.